**I'm new to all this. What is Cowork, and could a finance team on Windows use it in February 2026?**

Cowork is a way to use Claude in the Claude desktop app. You give Claude access to a desktop folder of your choosing, and it can read, edit, and create files directly in that folder. Anthropic said this lets finance teams start several analyses at once while steering Claude's thought process as it creates each deliverable.

As of February 5, 2026, Cowork was a desktop-only research preview in beta on all paid Claude plans. It started with Mac, and Anthropic listed Windows as coming soon, so Windows users did not yet have it on that date.